Keeping Google Drive tidy over the long term means scanning regularly for new unsorted files and duplicates. Claude can do that monthly and send a notification when something needs review, provided the computer is awake and has Claude Desktop and Chrome open at the time. The mechanism is a scheduled task, set up in Claude Desktop: it reuses the cleanup prompt, carries an extra line telling Claude to use the Claude in Chrome extension, and is set to require your computer.